A learner working through Claude Academy's MCP example application has just finished writing the client code that fetches documents from the server. The app starts without errors, but she wants proof that document content really reaches the prompt.

The feature she implemented is resource reading in MCP (Model Context Protocol), where a resource is data a server exposes so it can be included directly in prompts. It can be verified inside the application itself:

1. Type "@" followed by a resource name, for example "@report.pdf".
2. Check that an autocomplete list of available resources appears.
3. Select one, which includes its contents directly in the prompt.

If the list appears and the selected document's contents are included, her `read_resource` function is working, and Claude receives the document immediately without additional tool calls.